**The Claude Cookbook has a demo with clearing, compaction and memory all on at once. What fired when, and can I copy its thresholds into production?**

Don't copy them. The Claude Cookbook's context-engineering demo, published March 20, 2026, was tuned so that all three Claude API features would activate in one run.

Its research agent read documents in two batches. Both triggers, 200,000 input tokens for tool-result clearing and 180,000 for compaction, sat above the first batch's ~167K tokens. The second batch pushed context to ~330K. Clearing fired first, and `"keep": {"type": "tool_uses", "value": 6}` dropped the earliest reads, leaving ~210K. Compaction, which summarizes the conversation, then fired on what clearing left. The memory tool was active throughout.

A production configuration depends on your agent's specific context-growth pattern.